The builder of a chemistry tutoring app gave a cheaper model access to a stronger one for hard questions, yet answer quality has not moved. With the advisor tool on Claude Platform, the working model (the executor) can consult an advisor model, but merely adding the tool can leave it unused.

Anthropic saw this on GPQA Diamond, 198 graduate-level questions. Claude Haiku 5.5 and Claude Sonnet 5.5 each got a Claude Opus 5.5 advisor, at default effort, with no prompt asking for consultations. Neither executor called the advisor on any question. The pairings scored 0.5 points (Haiku 5.5) and 1.0 points (Sonnet 5.5) above the executor alone, both within run-to-run noise.

The developer should first check whether the advisor is being called at all. If it is not, the missing piece in Anthropic's runs, a prompt that asks for consultations, is the thing to try.